**Deciding where members run Claude Science code**

By default, a Team organization lets members run Claude Science code in Anthropic's cloud, in a virtual machine on their own computers, and over SSH, where shell commands have no sandbox, while remote control starts off. Enterprise defaults match, except that the choice about members' own computers is made during set-up. An Owner changes these through four settings, **Cloud**, **Members' computers**, **Remote Control** and **SSH**, in **Organization settings > Claude Science**. They appear once Claude Science has been set up and haven't reached all organizations yet.